A developer who wants Anthropic-hosted tools on the Claude API without sending a beta header has four server tools to pick from. Running code uses `code_execution_20250825`, `code_execution_20260120` or `code_execution_20260521`. Searching the web uses `web_search_20250305`, `web_search_20260209` or `web_search_20260318`. Fetching web content uses `web_fetch_20250910`, `web_fetch_20260209`, `web_fetch_20260309` or `web_fetch_20260318`. Searching among tools uses `tool_search_tool_bm25_20251119` or `tool_search_tool_regex_20251119`. Each string goes in the `type` field of an entry in the `tools` array.